SUSAR stands for Suspected Unexpected Serious Adverse Reaction. Anthropic's clinical-trial-protocol skill defines it as an event that is unexpected, related and serious, and says it requires expedited FDA/IRB reporting. Under the skill, an adverse event is expected if it is listed in the Investigator's Brochure, device labeling/IFU, Protocol Section 3.3 or FDA-approved labeling. It is unexpected if it is not listed, or if it shows greater severity, greater frequency or a different body system than listed.